`worktree_resume_refused` and `worktree_unverified` are `startup_failure_reason` values in the TypeScript Agent SDK (v0.3.274 or later), where the field says why Claude Code refused to start. `worktree_resume_refused` means the session's worktree failed its safety checks, or the resume was launched from inside that worktree. The result's `errors` array says whether running the same resume again continues without the worktree. `worktree_unverified` means the worktree couldn't be verified right now, and retrying may succeed.